Claude Security, Anthropic's product for scanning codebases and generating patches, is built around shortening the time between a scan and a shipped fix. That is how Anthropic frames it on the page for its webinar "Claude Security: Putting Claude to Work for Defenders". The page opens with the claim that "The metric that matters for security teams today is time from scan to shipped fix" and presents Claude Security as designed to close that gap.